Working with Claude's Batch API from Java calls for a set of batch-specific types, and the Anthropic Java SDK stores them apart from the single-message types. A class that refers to `MessageBatch` or `BatchCreateParams` won't get them from `com.anthropic.models.messages` itself. Those two, together with `MessageBatchIndividualResponse` and `BatchResultsParams`, are one level deeper, in `com.anthropic.models.messages.batches`.

```java
import com.anthropic.models.messages.batches.*;
```